# Case study: a tutoring assistant that reads course materials

A tutoring service built on the Claude Messages API lets students paste links to lecture notes. Claude retrieves them with web fetch, the tool that loads webpages and PDF documents. The team wanted two bounds: where Claude may fetch, and how much it may load.

```json
{
  "type": "web_fetch_20250910",
  "name": "web_fetch",
  "allowed_domains": ["example.com", "docs.example.com"],
  "max_content_tokens": 100000
}
```

**Where.** `allowed_domains` restricts fetches to the listed domains. Its counterpart, `blocked_domains`, names domains never to fetch, and a single definition cannot hold both, so the team chose the allow list. For sessions on Claude Managed Agents, the domain fields belong on the `web_fetch` entry of the agent toolset, and that entry takes `max_content_tokens` as well.

**How much.** Long HTML notes behaved as planned. Text beyond `max_content_tokens` was cut off, which kept token use under control. The team treated the number as a rough ceiling, since the limit is approximate and actual input tokens can vary slightly.

**The gap.** A student uploaded many photos of handwritten homework and then linked a PDF reader. The fetch returned a `web_fetch_tool_result` error with the code `content_too_large`. Lowering the token cap could not help, because the cap covers text content and leaves binary content such as PDFs alone. A fetched PDF is instead measured against the PDF page and size limits of the request, and the PDFs and images already in the conversation use up part of those limits.

**The fix.** The service began dropping homework photos from the history once they had been discussed, since removing them can let such a fetch succeed.